**Why a separate revision step works**

The revision step in a chaining workflow is a follow-up request to the Claude API that gives Claude its own earlier output plus targeted instructions for fixing it. It works because Claude can focus entirely on the revision task. During the original request, Claude has to balance content creation with constraint adherence, meaning writing the piece while also following every rule. The follow-up request removes that balancing act, since the content already exists.